After the agent in a sales-reporting tool produces a draft, the screen seems to freeze while the draft is checked against the team's quality checklist. Users reload the page, assuming a crash.

That pause belongs to the grader in an outcome-oriented Claude Managed Agents session. Such a session begins when the client sends `user.define_outcome`, which starts a loop in which the work is graded against a rubric and iterated on. The grader reports its progress through three events: `span.outcome_evaluation_start`, `span.outcome_evaluation_ongoing` and `span.outcome_evaluation_end`.

The interface can show "checking the report" on the start event, keep the indicator alive on ongoing events, and clear it on the end event. These are separate from `span.model_request_start` and `span.model_request_end`, which mark model inference, so a handler that matches only those two names misses grading. The events arrive on `GET /v1/sessions/{id}/events/stream`.